**What Millentic Interfaces can do**

Millentic Interfaces are internal apps that Claude builds through the Millentic connector. They run on the company's live data and follow the company's brand. An Interface can include forms, and it can trigger automations. Two kinds of sharing are described: an Interface can be shared with the team, or guests outside the company can be granted access to only what they should see.